**Q: Two of our admin sources for Claude Code each define MCP servers and environment variables. Will one source wipe out the other's?**

For MCP servers, it depends on the names. When `managedSourcesBehavior` is `"merge"` (Claude Code v2.1.242 or later), the `managedMcpServers` key combines the server names from every source. If two sources define a server with the same name, Claude Code applies the higher source's whole entry for that server.

Environment variables don't depend on merge mode. The `env` key merges per variable across admin sources under both `"first-wins"`, which is the default, and `"merge"`. You don't need to turn on `"merge"` just to have `env` entries from several admin sources combined.